**Comparing two charts in one question**

A retail developer named Lena has a working close-up tool for single images. Now a merchandiser wants to upload two charts and ask about both, and Lena plans to paste them into one wide picture first.

That step is unnecessary. The zoom tool in the Claude Cookbook recipe, defined with the Python SDK's `@beta_tool` decorator, takes an optional `image_index` parameter: 0 for the first image, 1 for the second, and so on, with 0 as the default.

```python
@beta_tool
def zoom(x1: int, y1: int, x2: int, y2: int, image_index: int = 0) -> list:
```

The recipe's wrapper function `ask_with_zoom_tool()`, which sends the images and runs the tool loop, accepts a list:

```python
ask_with_zoom_tool([chart_image, other_chart], "Which of the two charts has more categories?")
```

An index outside the list returns a text block saying that `image_index` is out of range.